# Turning skill scanning on and off in Claude Desktop on 3P: a timeline

Skill scanning in Claude Desktop on third-party (3P) has a model check user-saved skills, and from Claude Desktop 20.10192.0 uploaded plugins, for signs of malicious content. After a **Pass** or **Caution** result, the app also edits certain characters in the text files, such as line endings and curly quotes. This timeline follows one existing skill.

**Monday: the administrator turns scanning on.** The skill was saved earlier, so it isn't scanned and its files don't change.

**Tuesday: the user clicks Roll back.** Going back to an earlier version of the skill doesn't start a scan.

**Wednesday: someone edits a script in the skill directly on disk.** Scanning doesn't cover changes made straight to the files of a skill or plugin, so this edit goes unchecked.

**Thursday: the user saves the skill in the app.** This save is the first time that the app scans it. The skill passes, and its text files are rewritten. The file names remain the same, and files that the scan skips, such as a PDF, are left alone.

**Friday: the administrator turns scanning off.** Thursday's character edits stay in place, because switching scanning off restores nothing. If the user has their own copy of the skill, they can upload it again while scanning is off, and Claude Desktop saves that upload unchanged. The same applies to a plugin.